A support team lead wants an audit script that reads the help articles behind the team's Zoom virtual agent and checks on a sync, without editing any content. The Zoom plugin for Claude, kept in Anthropic's knowledge-work-plugins repository, lists the matching permission in its classic OAuth scopes reference under ZoomVirtualAgent. The scope, a named permission an app requests through OAuth, is `zva:read:km_kbs`, described as "View your knowledge bases and articles". Three APIs are associated with it: Get article, Get articles and Get sync. The script can use Get articles for the collection, Get article for a single entry and Get sync for a sync. Creating, updating or deleting articles belongs to a different scope, `zva:write:km_kbs`, which this read-only audit does not call for.